A Zoom Meeting SDK app on Linux needs a meeting number, a password, tokens and raw-data settings. The partner-built Zoom plugin in anthropics/knowledge-work-plugins stores them under nine keys: `meeting_number`, `token` (a JWT), `meeting_password`, `recording_token`, `onBehalfOf_Token`, `GetVideoRawData`, `GetAudioRawData`, `SendVideoRawData` and `SendAudioRawData`. Every value is quoted, including the true/false ones, as these sample lines show:

```
GetAudioRawData: "true"
SendAudioRawData: "false"
```

The plugin's Meeting SDK Linux reference calls the file that holds these `key: "value"` lines `config.txt`.